**Two places to fix when a credential sits in the add-in's query string**

To stop a gateway credential from travelling in the query string of Claude's Office add-ins (Claude for M365), an admin rewrites the manifest URL so that the token follows a `#`. A URL like this one:

```text
https://pivot.claude.ai/?gateway_url=https://ai-gateway.example.com/v1&amp;gateway_token=sk-gw-xxxxx&amp;m=excel3p-1.0.0.1
```

becomes this one:

```text
https://pivot.claude.ai/?gateway_url=https://ai-gateway.example.com/v1&amp;m=excel3p-1.0.0.1#gateway_token=sk-gw-xxxxx
```

The XML escape `&amp;` is kept wherever `&` separates parameters. Editing one location is not enough: the two that need the new URL are `SourceLocation` and the `Taskpane.Url` resource.